**How do I see what a particular role in my organization is actually allowed to do, using the Claude API?**

Call the List RBAC Role Permissions endpoint. RBAC stands for role-based access control, and this endpoint lists the permissions that one RBAC Role grants. It is a GET request, and it sits under the organization paths of the Claude API:

```
GET /v1/organizations/rbac_roles/{rbac_role_id}/permissions
```

You choose the role through the path itself. Replace `{rbac_role_id}` with the ID of the role you want to inspect, since `rbac_role_id` is the path parameter that identifies it. The list covers the permissions granted by that one role.